**Q: My agent caught the sponsor leaving at A-2201 in the Agent SDK workshop's account-intelligence breakout. What is it supposed to recommend after that?**

The reference answer in Anthropic's Agent SDK workshop (anthropics/agent-sdk-workshop) treats A-2201 (Pelledryn Data Sciences) as a champion transition. Its recommended play has four steps:

1. Do not handle the account as a standard renewal.
2. Get an introduction to the replacement for executive sponsor David Oyelaran as soon as that person is named, with the value story ready: usage data, feedback from the December quarterly business review, and the "essential" quote.
3. Deepen the relationship with Sarah Vance, the day-to-day owner and best remaining advocate.
4. Move the renewal conversation earlier if possible, while David is still there to give a warm handoff.